A genealogy website's Java backend has Claude transcribe notes from family letters. Its staging and production hosts each carry their own monitoring settings in the environment. A developer needs to fix one option in code and is about to retype all the others by hand so that they are not lost.

The Anthropic Java SDK makes the retyping unnecessary. `OpenTelemetryOptions.fromEnv()` is the starting point that keeps the OpenTelemetry tracing options `fromEnv()` read. Calling `toBuilder()` on that object allows selected options to be changed, and the built result goes to the client builder's `.openTelemetry(...)`.

```java
var envOptions = OpenTelemetryOptions.fromEnv();
var client = AnthropicOkHttpClient.builder()
    .fromEnv()
    .openTelemetry(envOptions.toBuilder()
        .tracerProvider(tracerProvider)
        .build())
    .build();
```

In this example the only change is the tracer provider, the application's own `tracerProvider` object. The remaining options stay as each host supplied them.